**`installationPreference` in `allowedPluginMarketplaces`**

`installationPreference` decides whether users of Claude Desktop on 3P (third-party deployments) install a marketplace's plugins themselves or get them automatically. It belongs to an `allowedPluginMarketplaces` entry and takes four values. `available`, the default, lets users add plugins. `auto_install` ("Added by default") installs the plugins and later ones too, but a removed plugin stays removed. `required` reinstalls at every sync. `by_plugin` defers to the entry's `plugins` map. On a public host, `auto_install` and `required` need a pin: a full commit SHA in `ref`, or `manifestSha256` for a `url` source.

```json
{
  "source": "github",
  "repo": "example-org/plugins",
  "ref": "<full commit SHA>",
  "installationPreference": "auto_install"
}
```